The Chat SDK × Claude Managed Agents quickstart, found at `managed-agents/chat-sdk` in the anthropics/claude-quickstarts GitHub repository, is a research analyst that works in a browser chat window with a sessions sidebar. It runs as a long-running Node server built on Hono. When the user sends a message, the page's `useChat` client posts it to `/api/chat`, and the web adapter of Vercel's Chat SDK (a universal chat layer) handles it in `onDirectMessage`. Every conversation is served by one Managed Agents session, which does the research on the server side.

```
browser (useChat) ──▶ POST /api/chat ──▶ onDirectMessage
```